The requests that a model gateway accepts decide how a self-hosted Claude Managed Agents server is configured for it. A gateway that speaks Amazon Bedrock's InvokeModel format needs `bedrock-invoke`. One that speaks the `rawPredict` format of Claude Models on Google Cloud (Google managed) needs `vertex-raw-predict`. If it handles Claude API requests yet has model IDs of its own, expects the credential in a different header, or works with short-lived tokens, choose `anthropic-messages`. In all three cases, set `inference.provider` to `gateway` and put the chosen value in `inference.gateway.format`.